# Decision guide: which Claude Code login fits your access?

Claude Code supports more than one way to authenticate. Individuals can use a claude.ai account, and teams can go through Claude for Teams or Enterprise, the Claude Console, or a cloud provider. Find the row that describes your access.

| Your access | How you authenticate |
|---|---|
| Claude Pro, Max, or Ultra subscription | Log in with your claude.ai account. |
| Claude for Teams or Enterprise | Log in with the claude.ai account that your team admin invited you to. |
| Claude Console | Log in with Console credentials, with or without creating an API key. |
| Amazon Bedrock, Google Cloud's Agent Platform, or Microsoft Foundry | Set the required environment variables before you run `claude`. |
| A Claude apps gateway that your organization self-hosts | Sign in with corporate SSO through `/login` or from VS Code. |
| Enterprise Admin Console sign-in, turned on by an Owner for your organization's provider or gateway | Run `claude auth login` in your shell and select your organization in the browser. |

Two rows need more detail.

**Cloud providers.** Besides setting environment variables, you can pick **3rd-party platform** at the login prompt. That option starts an interactive setup wizard for Bedrock and Agent Platform. For Microsoft Foundry, set the environment variables.

**Enterprise Admin Console.** This path applies only after an Owner has turned the sign-in on, and it has a Claude Code version requirement that you should check beforehand. You can tell that it worked when the terminal prints `Signed in to the organization`.

Your admin may narrow the choice, because admins can direct which login method developers use.